**Noopur Davis on early access through Project Glasswing**

Noopur Davis, Comcast's EVP, Chief Information Security and Product Privacy Officer, described what Comcast gained from Project Glasswing, Anthropic's limited access program for defenders of critical infrastructure. "Early access probably accelerated our understanding of the security capabilities of frontier AI models by about a year," Davis said in Anthropic's October 6, 2026 article. Davis added that the community Anthropic built around the program allows participants to share lessons learned, which helps the wider ecosystem.